**Why a label's rules changed overnight**

Consultants at Hannah's firm used to type any client name into a label on their Claude projects. Now only listed names are accepted, and she wants to confirm that a setting changed.

The label is a tag key for Claude projects, and the Compliance API records changes to its rules as `claude_project_tag_key_updated`. The activity covers:

- archiving the key or making it active again;
- switching between accepting any value and accepting only values from the key's list;
- changing the setting for asking for a value on new projects;
- changing the setting for allowing or requiring the key on chats and sessions.

Hannah's symptom matches the second case.

```http
GET /v1/compliance/activities?activity_types[]=claude_project_tag_key_updated
```

Edits to the value list itself are logged under another type, `claude_project_tag_key_values_updated`.